For long overnight jobs, a farm cooperative's harvest scheduler needs to ride out connection trouble without looping forever on a request that will never be accepted.

Around the Claude Managed Agents event stream, the reference Python loop separates the two cases by status code:

```python
while True:
    try:
        async with await sessions.events.stream(session.id) as stream:
            ...
    except APIError as error:
        status = getattr(error, "status_code", None) or 500
        if 400 <= status < 500 and status not in (408, 409, 429):
            raise
        print(f"Stream failed, reconnecting: {error}")
    await asyncio.sleep(1)
```

A 4xx status is raised, apart from 408, 409 and 429. Everything else waits one second and reconnects, including 5xx responses and errors with no status code. An error event delivered inside the stream has status 200, which falls outside the raised range and so reconnects too. `sessions` is the async client's `beta.sessions`.